Some features on Claude Platform can be used while they are still experimental, and some model capabilities can be tried while they are new, before the standard API includes them. The mechanism for that early access is the beta header. For instance, thinking between tool calls on Claude Opus 4.5 and Claude Haiku 4.5 in the Messages API requires the `interleaved-thinking-2025-05-14` header, and works only alongside the deprecated extended thinking.